To check how a veterinary appointment bot formats its confirmations, a developer wrote a tiny fake web server that returns hand-typed JSON pretending to be Claude. It is more code than the function it tests.

The Anthropic Rust SDK (the `anthropic` crate for the Claude API, in beta) includes a mock, a stand-in that answers with replies queued by the test. It is enabled as a dev dependency through the `test-util` feature:

```bash
cargo add --dev anthropic --features test-util
```

A test then takes three steps: create the mock, queue a reply, and hand its client to the code being tested.

```rust
let api = anthropic::transport::mock::MockHttpClient::new();
api.push_message(Message::mock("Booked for Tuesday."));
let confirmation = format_confirmation(api.client()).await;
```

`format_confirmation` is the bot's own function. `Message::mock` builds the reply from a string, `push_message` queues it, and `api.client()` supplies the client.